The Data Analyst plugin in Anthropic's anthropics/knowledge-work-plugins repository remains usable when no data warehouse is connected. The user can paste SQL results or upload CSV/Excel files, and Claude analyzes and visualizes them. Claude can also write SQL queries for the user to run manually; the user then provides the results, and Claude analyzes those.